For a table of stored verdicts, `webhook-id` serves as the key. This request header arrives with each signed `POST` that Anthropic sends to an Inference hooks AI security server, the HTTPS service a Claude Enterprise organization runs to allow or deny requests. Recording verdicts is a design choice, but a server that records them should key each one on this header. In a Python `BaseHTTPRequestHandler`, the header is read like this:

```python
record_key = self.headers.get("webhook-id")  # equals the body's request_id
```